Every case passed, yet `claude plugin eval` failed: in Claude Code this can happen when a baseline run, meaning a run of the case without the plugin, ended on an API error. A baseline score has no say in whether its case passes, so the case results look clean. The failed baseline run is still included in the count of the stderr warning "ended on an API error and scored 0 without grading", and any such run makes the command exit non-zero.